For a used-bicycle marketplace, a developer has a prompt that spends two paragraphs spelling out which details to pull from a seller's ad and what to call each one. The ad itself is a single line at the bottom.

Structured outputs on Claude Platform divide that work differently. The feature makes Claude's response follow a JSON schema sent with the request, so the schema defines the fields. The user message carries the source text and a short instruction, in the style of "Extract invoice data from: ...". In the Python SDK:

```python
import anthropic
from pydantic import BaseModel


class Listing(BaseModel):
    brand: str
    price: float


client = anthropic.Anthropic()
ad_text = "Selling my Northwind commuter bike, $220."

response = client.messages.parse(
    model="claude-opus-5-6",
    max_tokens=4096,
    output_format=Listing,
    messages=[{"role": "user", "content": f"Extract listing data from: {ad_text}"}],
)
```

To extract another detail, add a field to `Listing`.